A hiking-guide app got excellent results when its agent updated four hundred trail descriptions, and the developer wants to save the method in the team wiki. The method is a workflow: with dynamic workflows in Claude Managed Agents (beta), the agent writes a program that runs other agents and combines what they return. You can ask the agent for that program.

Timing comes first. Wait until the run has ended, which `workflow_run.status_ended` reports, and the session is `idle`. Then send a `user.message` that asks for the workflow word for word and tells the agent not to launch another run:

```text
Print the workflow that you started the run with, word for word, in one code block. Do not start another run.
```

The developer can copy the code block from the reply into the wiki.